**Frequently asked questions about who can use Claude Mythos 5**

*Is Claude Mythos 5 a different model from Claude Fable 5?*
No. Claude Mythos 5 (model ID `claude-mythos-5`) and Claude Fable 5 are the same model, with matching specifications and matching prices. The Mythos name marks a particular offering: the model is provided for defensive cybersecurity work, and only to organizations that Anthropic has verified.

*What is it meant to be good at?*
Anthropic describes Claude Mythos 5 as the most capable model for cybersecurity and biology research. Verification is required before an organization can use it.

*How does an organization become verified?*
Anthropic runs several verification programs, and the Cyber Verification Program is one of them. An organization requests access by applying to whichever program covers its use case. Organizations that have not been verified through one of these programs cannot use Claude Mythos 5.

*When did it come out, and how long will it stay?*
The release date was June 9, 2026. Its lifecycle status is "Active (verification required)". Retirement will come no sooner than June 9, 2027. That date is the earliest possible retirement, not a scheduled shutdown.

*Is it the newest Mythos model?*
It is not. Claude Mythos 5.2 is the current model in the Mythos line. Teams that already run on Claude Mythos 5 can follow Anthropic's migration guide, which explains what changes when moving from Claude Mythos 5 to Claude Mythos 5.2.